Organizations that use Claude Desktop through Amazon Bedrock, Google Cloud, or Microsoft Foundry get chat and Claude Cowork in one message box by default, provided they run a current version of the app. Anthropic's Claude changelog announced this default along with general availability. The combined experience that reached general availability for these organizations is named unified Claude.